The owner of a small firm that restores antique clocks uses Claude for business writing. Her trade is so narrow that she suspects any usage statistic mentioning it would point straight at her company and a handful of competitors.

Clio, Anthropic's system for privacy-preserving usage analysis, has protections aimed at this small-group problem. When Anthropic uses Clio for research or aggregate product-usage analysis, the system applies multiple privacy safeguards. Two of them are minimum aggregation thresholds and automated verification. Their purpose is to ensure that results do not reveal information about individuals or about small groups of customers, which covers a niche like hers as well as a single person.

These safeguards are described for research and aggregate analysis. Anthropic's separate safety-focused version of Clio works differently: its results can be linked back to individual accounts, and strict access controls limit who can see them.